**Q: I know about giving Claude an example answer in text prompts. Can I do something similar with pictures? How would that even work?**

You can, and the technique is called one-shot prompting. You give Claude an example image together with its correct analysis, and only then ask it to analyze the target image, meaning the one you want answered.

Claude Academy's "Claude with Amazon Bedrock" course illustrates this with marbles, in an example that doesn't name a model version. An example photo labeled as containing 11 marbles came first, followed by the target photo. Claude correctly replied, "I count 12 marbles in this image."

On Amazon Bedrock, each picture needs its own image part, so the example and the target take two, and both count toward the limit of 20 images per request.